Managing vaults as code from the Anthropic CLI (`ant`) became possible on 2026-09-18, and having file paths resolved inside a deployment's `vault_ids` became possible on 2026-10-14. Both abilities belong to the `ant apply` command. The first came with release 1.34.0 and the second with release 1.41.0, so a setup relying on both needs 1.41.0 or newer.